`artifact_organization_wide_sharing_enabled` and `artifact_outside_organization_invites_enabled` are two update types in `ClaudeOrganizationSettingsUpdated` activities from the Claude Compliance API (`GET /v1/compliance/activities`). The first records a change to the artifact organization-wide sharing setting. The second records a change to the setting that allows email invitations to an artifact for people outside the organization. Each reports `previous_value` and `current_value` as optional booleans that can be null.